`/policy-monitor` is a skill in the privacy-legal plugin of Anthropic's claude-for-legal repository. It crawls the folder or shared drive where a team saves completed privacy impact assessments (PIAs), data processing agreement (DPA) reviews and triage results, looking for signs that practice has drifted ahead of the written policy. The plugin's cold-start interview also asks where the actual privacy policy document is kept, so that edits can be suggested when drift is found.